Every month, a marketing coordinator at a furniture retailer builds a deck in the company's house layout and a workbook with a fixed arrangement of tabs and columns. He worries that if he brings in an AI assistant, he will spend an hour reformatting whatever it produces.

File setup is one of the four topics in "Best Practices: Claude for Excel and Claude for PowerPoint," Anthropic's on-demand webinar. The session teaches how to set files up so that Claude understands a user's templates, slide masters (the base slides that define a PowerPoint deck's layouts) and data structures from the start. The stated aim is for Claude to generate outputs that fit the workflow the user already has instead of requiring heavy cleanup. For the coordinator, the preparation goes into the deck and workbook themselves, so that Claude knows their structure from the beginning.